**Files, Skills, Batches, and other fully gateway-routed Console pages on Claude Platform on AWS**

**Files**, **Skills**, **Batches**, **Sessions**, **Environments**, **Credential vaults**, **Memory stores**, and **Webhooks** are Claude Console pages that read and write their data through the AWS gateway on Claude Platform on AWS. The **Encryption keys** section of the Data retention page does the same. Because the gateway is where IAM actions for Claude Platform on AWS take effect, those actions govern what a signed-in principal can access in each of these places.